**Which endpoints do I probe on a Claude apps gateway replica?**

*Setting up liveness and readiness checks. What paths, and what's the difference?*

Send the liveness probe to `GET /healthz` and the readiness probe to `GET /readyz`, on each replica of the Claude apps gateway. The readiness endpoint checks that the gateway's store is reachable.

One setting changes how quickly `/readyz` reacts. With a readiness grace period configured, the endpoint goes on reporting ready for up to the length of that period after the store stops answering. During that window a replica can pass its readiness check even though the store isn't responding, so keep this in mind when you read probe results during a store outage.